**My last Activity Feed window ended at 08:00:00. Should the next one start at 08:00:01 so that nothing is counted twice?**

Start it at exactly 08:00:00. On Anthropic's Compliance API Activity Feed, use `created_at.gte` for the lower bound and `created_at.lt` for the upper bound, and reuse the previous window's `lt` value as the next window's `gte`. Consecutive windows then tile with no gap and no overlap:

```text
window 1: created_at.gte=2026-04-20T07:00:00Z  created_at.lt=2026-04-20T08:00:00Z
window 2: created_at.gte=2026-04-20T08:00:00Z  created_at.lt=2026-04-20T09:00:00Z
```

Starting at 08:00:01 would leave a one-second hole. Timing matters as well: keep `created_at.lt` at least 1 minute in the past, so that every activity in the window is already queryable. Security posture activities can take longer than that minute.